Claude Tag is Claude working in a team's Slack channels, available to organizations on a Team or Enterprise plan. Its setup flow does not ask for the team's other tools. An admin gives Claude Tag access to those tools after launch. Inside each one, Claude Tag signs in with an account of its own, so the actions it takes there are performed as Claude Tag and not as the person who tagged it in Slack.